Before a partner meeting, a junior analyst at a seed fund is asked which other firms have put money into the same startups as his own, and who exactly backed one particular company. The Carta Investors plugin for Claude has a skill for these questions, carta-co-investors. It produces an interactive co-investor report built from Carta SPA (stock purchase agreement) and cap table data. The report has clickable portfolio drill-downs, so the analyst can click through for more detail on the portfolio. Its description names two uses: co-investor analysis, and asking who invested in a specific portfolio company. Both of the analyst's tasks fall under those uses, so he can request the full report and also ask about the single company by name.